Pine Labs Payments Assistant, the plugin that connects Claude to a Pine Labs merchant account, lists 13 tools in the Claude marketplace. Nine of them work with payments data, such as `get_order_details` and `get_settlement`. The remaining four are `detect_stack`, `integrate_pinelabs_checkout`, `get_api_documentation` and `list_plural_apis`. The plugin covers both payments queries and integration help for developers.